# What Google receives when Claude shows a map or the weather

Among the kinds of visual and interactive content available in Claude on Team and Enterprise plans, maps and weather content share one provider: Google Maps. Producing this content therefore involves a third-party service, and the data that passes to it falls under Google's privacy policy.

The prompt, meaning the text that the user typed to Claude, is not part of that data. Claude transforms the user's query into a generic search request, and the request is what goes to Google. A person who writes a long message about an upcoming trip and asks for the weather at the destination does not have that message forwarded.

It would be a mistake, though, to conclude that the generic request is the only thing Google gets. Two more pieces of information are involved, and Google uses them to return relevant results:

1. **The user's IP address.** Google receives this along with the request.
2. **The user's location data.** Google receives this only if the user has consented. Without consent, location data is not passed on.

The consent condition attaches to location data alone; it does not apply to the IP address.

This arrangement does not extend to every element of Claude's visual and interactive content. Interactive inputs involve no third-party services at all, so neither Google nor any other outside provider takes part in them. Maps and weather content rely on Google Maps, and image results rely on a different provider, Bing Image Search.